A JSON body whose `type` is `"plugin_version"` describes one version of a Plugin in the Claude API. The example of such a body has `manifest_version` set to `"1.2.0"`, `reach` set to `"contained"` and `release_notes` set to `"Adds a review checklist for database migrations."`. It also carries `id`, `plugin_id`, `display_name`, `description`, `components`, `content_scan`, `created_at` and `created_by`. This is the example 200 response of Get Plugin Version (`GET /v1/organizations/plugins/{plugin_id}/versions/{version}`), a Plugins API endpoint for Claude Enterprise organizations only.